**Chat capability after the chat and Cowork deprecation date**

Chat becomes the capability that decides access to unified Claude once a Claude Enterprise organization passes its deprecation date for the separate chat and Cowork experience, if it has one. To keep a member off unified Claude after that date, remove Chat from all of their custom roles. The cost is that this removes the member's chat access entirely. Custom roles remain usable for limiting connectors, scheduled tasks, Computer access, and Claude in Chrome.